**Prerequisites for a custom HTTP API connector in Claude Tag**

A custom HTTP API connector in Claude Tag needs three things from the service being connected. The first is a service-account credential, meaning an API key, token, or OAuth client, and not the admin's personal login. The second is the API host, for example `api.example.com`. The third is how the API authenticates, that is, which header or flow it expects. An admin who is unsure of the credential type can check the service's API authentication docs.